**Does a reply mode chosen in Slack count as a stored Claude Tag setting?**

A person can choose a reply mode in Slack, and a read can return it, but the Activity Feed still doesn't treat that choice as a stored setting for one purpose. The same goes for the model that a code channel (one started from another channel) begins with. So when you change such a channel through the Claude Tag API, a beta limited to Claude Enterprise, the resulting `ccr_agent_updated` event can still carry the marker for "nothing stored and no Bundle attached before this request." That marker in `updated_fields` is `is_virtual`.